**Q: Something between turn 7 and turn 8 of my Claude conversation broke prompt caching. How do I find the culprit?**

Use cache diagnostics, a prompt caching feature of Claude Platform built to explain cache misses. It compares a request with your previous one and reports where the prompt prefix changed.

That location is the useful clue because of how the cache works: prompt caching reuses a prefix, the opening portion of a prompt, that was cached from a recent request. In your case, turn 8 is the request and turn 7 is the previous one. The report points to where their prefixes diverge, and you can then inspect whichever part of your code builds that portion of the prompt.